**Q: Odd one: we blocked a domain in Claude Tag, nothing else in our scopes allows it, and Claude still opened a page from that site in Slack. We're on an Anthropic-hosted environment. How?**

The built-in fetch tool could explain it. In an Anthropic-hosted environment, a Claude Tag domain block doesn't apply to pages Claude opens with its built-in fetch tool. Those pages follow the environment's network access setting instead. A block set on a channel, a workspace, or the **Slack** page acts on the requests that Agent Proxy receives, where Agent Proxy is the component that forwards or blocks them. Check the network access setting of the environment the channel uses, since that setting governs which pages the fetch tool opens.